A limited partner's share of a fund's result for the period can be computed in two steps. First, sum the realized and unrealized profit and loss (P&L) and deduct both the management fee and fund expenses. Second, multiply what remains by the LP's percentage, written LP%. The product is the allocated net income or loss that gets added to the LP's capital account in the formula used by `nav-tieout`, a skill from the statement-auditor agent plugin in Anthropic's anthropics/financial-services repository on GitHub.